**Instruction first, then the user's question?**

*It feels natural to me to insert the new rule before the user speaks: assistant reply, then `SystemMessageParam`, then the user's next message. Does the Anthropic C# SDK's `Messages` list work that way?*

That order breaks both placement rules for a mid-conversation system message in the Claude API. The entry immediately before a `SystemMessageParam` must be a user message, and yours is an assistant reply. The entry after it must be an assistant turn, or nothing at all, and yours is a user message. Swap the last two entries:

```csharp
messages.Add(new UserMessageParam { Content = "Now review the calling code." });
messages.Add(new SystemMessageParam { Content = "From now on, include type annotations." });
```

Here the system message is the final entry. On later turns it can stay in place with Claude's reply appended after it.